A graduate researcher wants a chat button that gathers every message from her supervisor since the start of 2024. Her script first has to find and read those messages.

In Anthropic's Email Agent Demo, an action's handler receives an `ActionContext`, and `context.emailAPI` on it provides read access through five methods. `getInbox` takes options such as `limit` and `includeRead`. `searchEmails` takes a filter such as `from`. `searchWithGmailQuery` takes a Gmail query string, which suits her sender-and-date search. `getEmailsByIds` fetches several messages by ID, and `getEmailById` fetches one. Each call is awaited:

```typescript
await context.emailAPI.getInbox({ limit: 30, includeRead: false });
await context.emailAPI.searchEmails({ from: "sender@example.com" });
await context.emailAPI.searchWithGmailQuery("from:sender after:2024/01/01");
await context.emailAPI.getEmailsByIds(["id1", "id2"]);
await context.emailAPI.getEmailById("email-id");
```